**Q: Cost is capped on our Claude eval tuning. Which files feed the running total, and what happens near the cap?**

Add up two sources, every round: the `results.jsonl` files, and the billed usage recorded for failed attempts in `errors.jsonl`. An attempt that failed can still have been billed, so leaving it out understates spend. Compare that cumulative figure with the ceiling agreed before the hill-climbing loop (eval, change, re-eval) began. If the next round would go over, get the user's approval first rather than afterward. The ceiling isn't a wall either: when the held-out test score is clearly still climbing, offer to continue instead of silently stopping at the limit. All of this applies when cost is a guardrail for the run.